**Got `thread_unsupported_request`. Retry with a new thread?**

No, drop the thread for this conversation. On the Claude Messages API, message threads (beta `message-threads-2026-08-12`) can return that code in `error.details.error_code` on either kind of request: the create that starts a thread or the continue that extends it. When you send `thread` yourself, handle both cases the same way. Mark the conversation as unthreaded, send the failed turn again without `thread`, and leave the field off every later turn too. Around a create request in Python, the handler is:

```python
except anthropic.APIStatusError as e:
    if error_code(e) != "thread_unsupported_request":
        raise
    threaded = False
```

Here `error_code` is your function that reads the code from the error body, and `threaded` is a flag that you keep for the conversation.